**An error in place of data, or no tool at all**

Two different complaints can come from an agent that talks to external tool servers through self-hosted Claude Managed Agents. If the call ran but the model saw an error instead of the data, check whether the output exceeded 8 MiB, the point beyond which the server refuses it. If the tools are absent altogether, a connection may have failed without a retry, and recovering them might take a fresh session. Both are behaviors of MCP tools on your own server.